An online toy shop's gift guides are known for bubbly paragraphs, plenty of emoji and cheerful praise for the reader. The developer plans to switch the guide generator to Claude Opus 4.8 and keep the old style prompt unchanged.

That prompt needs another look first. Long-form prose style might shift with any new model, and Claude Opus 4.8 starts from its own baseline: it tends to be direct and opinionated, keeps validation-forward phrasing (wording that leads with affirming the reader) to a minimum, and uses emoji sparingly. The shop's voice differs on each of those points. A product that relies on a specific voice should re-evaluate its style prompts against this baseline. In practice, the developer generates a few guides with Claude Opus 4.8, compares them with published ones, and writes any missing traits, such as warmth or emoji use, into the prompt.